**Worked example: a Python lookup table for computer use headers**

An evaluation harness runs the same desktop task against several Claude models through the computer use tool on the Claude API. Older models need a beta header, so the harness stores the pairing as data:

```python
COMPUTER_USE_BETA = {
    "claude-opus-4-7": "computer-use-2025-11-24",
    "claude-opus-4-6": "computer-use-2025-11-24",
    "claude-opus-4-5-20251101": "computer-use-2025-11-24",
    "claude-sonnet-4-6": "computer-use-2025-11-24",
    "claude-haiku-4-5-20251001": "computer-use-2025-01-24",
}
```

The harness passes the value through `betas` in the Python SDK's beta namespace on every request. The first four models use the `computer_20251124` tool version. Claude Haiku 4.5 is the odd one out: it pairs `computer_20250124` with `computer-use-2025-01-24`, and it is beta on all listed platforms, including Microsoft Foundry (hosted on Azure), where no other model is in beta. Claude Opus 4.5 is deprecated on Anthropic-operated platforms.

All five rows apply on the Claude API, Google Cloud (Anthropic managed and Google managed), Microsoft Foundry (hosted on Anthropic), Amazon Bedrock (bedrock-runtime) and Claude Platform on AWS. On Amazon Bedrock, only the Claude Opus 4.7 and Claude Haiku 4.5 rows have a listed beta model behind them.

Newer models stay out of the table because their status is available rather than beta. On the Claude API there are fourteen: Claude Fable 5.2, 5.1 and 5, Mythos 5.2, 5.1 and 5, Opus 5.6, 5.5, 5 and 4.8, Sonnet 5.6, 5.5 and 5, and Haiku 5.5. Both Google Cloud offerings and Foundry hosted on Anthropic list the same fourteen, the broadest set of any platform.